A release engineer maintains a wiki page listing the GitHub organizations linked to the company's Claude organization, and it is forever out of date. The Compliance API tracks changes to these version control system (VCS) connections. In the response of `GET /v1/compliance/activities`, a `ClaudeOrganizationSettingsUpdated` activity includes an `updates` entry of type `vcs_connections`:

```json
{
  "type": "vcs_connections",
  "previous_value": [],
  "current_value": [
    { "type": "github", "org_name": "example-labs" }
  ]
}
```

Each value is an array of objects, or null. Every object has a `type` for the provider, with `"github"` the only one listed, and an `org_name` string. It may also have an `org_id` string and `metadata`, a map of strings; both are optional and nullable. Comparing the arrays before and after shows which connection was added or dropped, and `org_name` is the field the wiki job can count on finding.